**Q: We switched off user-added plugin marketplaces in Claude Desktop's managed configuration. How does that reach the Claude Code sessions inside it?**

It travels as a parent setting, one that Claude Desktop passes when it starts Claude Code. Claude Desktop 2.16120.0 or later sends a `strictKnownMarketplaces` allowlist when its managed configuration turns user-added plugin marketplaces off. Claude Code v2.1.282 or later honors that allowlist as long as the winning managed source doesn't set its own. Both versions matter. Claude Code can also ignore parent settings on a machine with admin-supplied managed settings unless `parentSettingsBehavior: "merge"` is deployed. If your fleet restricts marketplaces, set `strictKnownMarketplaces` in the winning managed source.